Three to five sections, each under a descriptive subheading and backed by points, examples or data references, form the body of a blog post drafted with Anthropic's marketing plugin. Ahead of them come 2-3 candidate headlines and an introduction that hooks the reader with a story, bold statement, statistic or question, and after them a conclusion with a clear call to action. A suggested primary keyword goes in the headline and first paragraph, while related keywords go in subheadings. The plugin's draft-content skill, in the anthropics/knowledge-work-plugins repository, specifies this outline.